Projects that skip from Claude Haiku 3 or Claude Haiku 3.5 straight to Claude Haiku 5.5 have a few extra checks beyond those for every starting model. Their prompts need a review. Any logic that compares a tool call's string parameter for an exact match should tolerate a newline at the end of the value. Finally, the code that inspects why a Messages API response ended needs cases for two `stop_reason` values:

```text
stop_reason: "refusal"
stop_reason: "model_context_window_exceeded"
```